A finance team wants to go live with an AI supplier the company has never used. Their in-house lawyer is assessing the use case and realizes nobody has looked at the supplier's AI contract terms.

The aia-generation skill has a handoff for this. The skill drafts AI impact assessments in the ai-governance-legal plugin of Anthropic's claude-for-legal repository. When a new vendor is involved, it tells Claude to raise a flag: if no AI addendum has been reviewed for that vendor, the vendor review skill should be run before production.

```
/ai-governance-legal:vendor-ai-review
```

Two conditions trigger the step: the vendor is new, and no AI addendum has been reviewed for it. The timing is also fixed as before production, so the lawyer runs the review ahead of the finance team's go-live.